# How to get a local file into an artifact in a Cowork session

This guide applies to a Cowork session running on your own machine in the Claude Desktop app. When Claude names a local file for an artifact, Claude Code tries to confirm that it is a regular file inside the session's connected folders.

**1. Recognize the refusal.** When that confirmation fails and the session can't show you an approval card for the file, as in a session set to skip all approvals, Claude Code won't read it. The Artifact tool result says:

```text
Reading a local file from outside this session's connected folders, or through a link, needs the approval card, and no one can answer it in this Cowork session. Use a plain file inside the connected folders; do not retry this file in this session.
```

If the file couldn't be examined at all, the result names that failure instead:

```text
cannot read file_path (ENOENT) — the file could not be examined, and no one can answer the approval card in this Cowork session. Check that the file exists as a plain file inside the connected folders, then retry with that path.
```

**2. Look at the path.** Causes include a path outside the connected folders, a path that passes through a symbolic link, and a path spelled in a way that can name a different file than it appears to.

**3. Decide whether the exact file matters.** Usually you can leave things alone, because the message tells Claude to use a plain file inside the connected folders.

**4. Copy the file if it does matter.** Put a copy in one of the connected folders as a regular file, not a symlink, and ask Claude again.